Because nobody is present to answer questions during the work, `/math-proof:solo` instructs Claude to proceed unattended and never pause to ask. This Claude Code skill from Anthropic's math-proof plugin also rules out looking things up on the web or running code, so the problem has to be handled by reasoning alone. Shell use is confined to three commands: `mkdir`, `cp` and `cmp`.